Half-price overnight processing sounds ideal to the founder of an event-planning tool. She asks her developer to apply it to everything: the venue-research assistant built on Managed Agents, plus the 12,000 venue blurbs that get rewritten each month.

Only part of that request can be met. Batch processing, provided by the Message Batches API, takes large volumes of Messages API requests and runs them asynchronously at a 50 percent discount. It is supported for the Messages API. For Managed Agents it is not available, so the research assistant cannot be batched.

The blurbs are a good match. Each rewrite can be expressed as one independent Messages request with a unique `custom_id`, and 12,000 is well under the limit of 100,000 requests per batch (a 256 MB size limit also applies). The developer submits them to `/v1/messages/batches`, polls for status, and leaves the Managed Agents assistant as it is.